Member-to-member invites, which allow non-admin members of a Claude organization to invite teammates by email, start in a different state on each plan. They are enabled by default for new Team organizations and disabled by default on Enterprise plans. Admins can enable or disable them from the admin settings. While the feature is disabled, only admins can send invitations.